**My script marks a customer as unlinked whenever the revoke call returns success. Good enough?**

Not quite. Read `revoked_connection_ids` in the response from `https://auth.claude.com/v1/oauth/revoke`. An empty list says that the request found no connection to end. Usually the connection had already ended or the ID was unknown, and the list looks the same in both cases.

Confirm by checking the customer's Linked billing status as your operator service account, whose access token is in `ANTHROPIC_AUTH_TOKEN`:

```bash
curl "https://api.anthropic.com/v1/user_profiles/uprof_01HV9Z?oauth_app_id=clid_01ABcDeFgHiJkLmNoPqRsTuV" \
  -H "authorization: Bearer $ANTHROPIC_AUTH_TOKEN" \
  -H "anthropic-version: 2026-10-21" \
  -H "anthropic-beta: user-profiles-search-2026-08-30"
```

In `connection_status.type`, `disconnected` means that the profile's connections have ended, and `connected` means that one to your app is still active. Claude Platform OAuth, which includes Linked billing, is in beta.